A frontend engineer at an insurance company is designing colored badges for a screen that tracks staff requests for higher spending caps. He needs to know every state a request can be in and every time window it can cover, so no badge is missing. The Claude API's `SpendLimitIncreaseRequest` object, which the Deny Spend Limit Increase Request endpoint returns, gives both as fixed sets of strings. Its `status` field is `"approved"`, `"denied"` or `"pending"`, so three status badges cover it. Its `period` field is `"daily"`, `"weekly"` or `"monthly"`, which gives him three window labels. A request with `"status": "denied"` and `"period": "weekly"`, for example, would appear as a refused request for the weekly period.